**Code review: a Python file-frame handler that trusts too much**

This function comes from an AI security server for Inference hooks, the Claude Enterprise feature in which Anthropic asks your HTTPS service for allow or deny verdicts. It handles file frames, sent for uploads when file checks (beta) are on.

```python
def decide(frame, blocked_ids):
    f = frame["file"]
    print(frame)
    if f["file_name"].endswith(".txt"):
        return {"action": "allow"}
    first = f["sensitivity_labels"]["labels"][0]
    if first["label_id"] in blocked_ids:
        return {"action": "deny"}
    return {"action": "allow"}
```

**`print(frame)` exposes personal data.** `actor`, `file_name`, and `content` can all hold it, so they stay out of general-purpose logs.

**The extension proves nothing.** The caller can pick `file_name`, and Anthropic can clean or shorten it. The caller can also influence `media_type` and `size_bytes`, and none of the three has to match the file. If the handler later opens `data`, those bytes are unchecked and may be malformed or crafted to harm a parser.

**`labels[0]` fails in three ways.** `labels` comes with `type` `found`, not with `unreadable`, `not_applicable`, or `not_checked`. The list can be empty, meaning that no label was found. It can also hold up to 16 labels in no set order, so loop over all of them.

**Normalize `blocked_ids`.** A `"mip"` label's `label_id` is a lowercase GUID without braces, so uppercase or braced entries never match. If you also compare `entra_tenant_id`, it has the same form and is `null` unless the label names exactly one tenant as a GUID.

**A missing label is weak evidence.** A Microsoft Purview label is text inside the file, and anyone able to edit the file can alter or delete it.